Anyone researching which products work with Identity Assertion JWT Authorization Grants (ID-JAGs), the tokens at the center of MCP Enterprise-Managed Authorization, may want a list that includes requesting applications too. A community list of implementations with that coverage is hosted on oauth.net at https://oauth.net/cross-app-access/, and it is known as the Cross-App Access directory.